An unattended agent run that fails should leave a log line stating what kind of failure occurred, why the run stopped and what it cost. The scheduled repository reviewer in the Claude Cookbook gets all three from the exception that the Python Claude Agent SDK raises for a terminal error result. The kind is in `exc.subtype`, the reason is in `exc.terminal_reason`, and the spend comes from this lookup, with "n/a" printed whenever the value is not an int or float:

```python
cost = (exc.data or {}).get("total_cost_usd")
```

The handler that binds `exc` is `except ResultError as exc:`.